**Q: Gusto shows as connected with a green badge, so payroll-prep has what it needs to stage the run, right?**

Not necessarily. The payroll-prep skill in Anthropic's small-business plugin says never to treat a green connection badge as proof the data is there. Before staging, it pulls the roster with `list_employees` and the schedules with `list_pay_schedules`. If the company reports a headcount while either list comes back empty, or the blockers call errors instead of answering, Gusto is connected but not delivering. The skill then tells Claude to stop staging, offer the spreadsheet path and state the problem in one line, such as "Gusto is connected but returned no employees or pay schedules, so I cannot stage a run against it". A run is never built from an empty roster.